Agentic capabilities, a security posture suited to regulated environments and a rapid pace of innovation were what decided the matter when Bristol Myers Squibb picked an AI platform for the whole company. According to Anthropic's case study "Speeding up new medicine discovery," the pharmaceutical company made that selection in May 2026, and the platform it selected was Claude Enterprise.